A two-request design for Claude Sonnet 5.5 separates solving from formatting: the first Claude API call obtains the answer to a multistep task, and a second call produces the JSON. Testing showed high answer accuracy and high JSON compliance with this arrangement. Both cost and latency were very high, though. For single-request handling of the same tasks, Claude Sonnet 5.5 can use adaptive thinking with structured outputs, plus either the system prompt line "Think the problem through before you answer." or `xhigh` effort.